To see extra options and commands while chatting with Claude, type "/" or click the "+" button, which sits in the lower left. Starting a conversation needs neither step, since typing a message (called a prompt) and clicking the submit button is enough. All of these controls belong to the Claude chat interface.